The bedrock-runtime platform, written Amazon Bedrock (bedrock-runtime), marks classifier refusals Available in the Messages API. These are responses returned when a safety classifier declines a request. Its models are Claude Fable 5.2, 5.1 and 5, Claude Mythos 5.2 and 5.1, Claude Opus 5.6, 5.5 and 5, Claude Sonnet 5.6 and 5.5, and Claude Haiku 5.5. That list is longer than the ones for the other two AWS platforms, Amazon Bedrock and Claude Platform on AWS.